In Workload Identity Federation (WIF) on Claude Platform, the `name` field labels three kinds of resource: federation issuers, federation rules and service accounts. One constraint covers all three. The value must match the regular expression `^[a-z0-9-]+$`, which permits only lowercase letters, digits and hyphens, and its length must fall between 1 and 255 characters. A name such as `ci-deploy-01` passes, while `CI_Deploy` fails because it contains uppercase letters and an underscore.